Having already built file editing for a screenplay-formatting app with Claude's text editor tool, a developer now adds notes that persist between chats. The draft handler answers every failure with the same word, "failed".

Persistent notes call for Claude's memory tool, whose file commands the application executes. Its error-handling patterns are similar to the text editor tool's, so the earlier approach will feel familiar. Each memory command, however, has its own documented error messages, and these replace the generic one. For example:

- `create`: `"Error: File {path} already exists"` (overwriting instead is also a valid choice)
- `str_replace`: `"Error: The path {path} does not exist. Please provide a valid path."`
- `insert`: `"Error: The path {path} does not exist"`
- `rename`: `"Error: The destination {new_path} already exists"`

The message goes in the tool result's `content`, with `is_error` set to `true`.